What was assumed, how tokens are spent, what will be done and what was left alone: a Claude API cost pass records all of this before handing over edits. The assumptions cover scope, quality bar and baseline. Chosen levers come with their measured expectations, and deliberately skipped ones come with reasons. Together with the token profile, these make up the cost profile and plan, the first of two deliverables from `/claude-api cost-optimize`. The set of changes is the second.